`--exit-if-unused-min <n>` tells the Claude Code self-hosted runner to exit after N minutes of polling during which no work was ever assigned to it. It exists for autoscaler scale-down. The default is `0`, which disables the exit. Its environment variable, `SELF_HOSTED_RUNNER_IDLE_SHUTDOWN_MS`, takes milliseconds rather than minutes. The runner executes Claude Code cloud sessions on your hosts as part of self-hosted environments, in public beta on Team and Enterprise plans.

```bash
claude self-hosted-runner --environment-secret-file /etc/runner/secret \
  --exit-if-unused-min 10
```